Exit status 19 from `srt-win exec`, with nothing launched, is what happens on Windows when a session requests open loopback on a machine installed with it closed, or closed loopback on a machine installed with it open. Library callers see `initialize()` reject with a `WindowsSandboxError`, and the dependency check, if handed the configuration, returns an error. All three point to the single install command that should be run. Anthropic Sandbox Runtime (srt), in its alpha Windows support, uses the code `wfp_loopback_mismatch` in both the exception and the error line.